**Decision guide: where to put context and configuration in Claude Code**

Claude Code gained several places for rules, files and servers between versions 0.2.67 and 1.0.7. The right one depends on what is being supplied and for how long. Each answer below names the version that introduced the behavior.

**Are these permission rules that a project should share?** Save them in `.claude/settings.json`, which has been able to hold shared project permission rules since 0.2.67.

**Are you looking for `allowedTools` or `ignorePatterns`?** Version 1.0.7 migrated both from `.claude.json` to `settings.json`. That release deprecated the `claude config` commands, so edit `settings.json` instead. It also gave the `/allowed-tools` command its new name, `/permissions`.

**Should a file load on launch?** Import it from the project's CLAUDE.md file. Since 0.2.107, CLAUDE.md files can import other files. Add a line like this to `./CLAUDE.md`, and the additional file is loaded on launch:

```
@path/to/file.md
```

**Do you want to add a file from the prompt?** @-mention it. Version 0.2.75 made an @-mention add the file directly to context.

**Is it an image?** Drag the image file into the prompt, or copy and paste it there, which 0.2.75 also enabled.

**Is it an MCP (Model Context Protocol) server for one-off use?** Version 0.2.75 added a flag that takes the path of a file:

```bash
claude --mcp-config <path-to-file>
```

The `@` sign serves two purposes here: in the prompt it adds a file to context, and in `./CLAUDE.md` it imports a file at launch.